A team lead at a warehouse software company is choosing conference sessions for two junior developers. Both learn poorly from slides and better by changing real code and watching the results, so he looks for something practical about splitting up a bloated agent.

The Code w/ Claude 2026 session "Tool, skill, or subagent? Decomposing an agent that outgrew its prompt" fits that need, according to its description. It teaches the framework for placing logic in a tool, a skill, or a subagent by doing. Participants inherit an inventory agent that runs to 402 lines, then decompose it live on Claude Managed Agents. After every change they run evals, meaning tests of the agent's behavior, to see what flips. His developers would therefore watch each restructuring step get checked against results as it happens.